**Operating Claude on Bedrock: questions from a platform team**

*Can we pull usage figures from the Usage and Cost API?*
Not on Amazon Bedrock's `bedrock-runtime` endpoint. Usage and Cost is one of five API endpoints unavailable there. The others are Admin, Compliance, Models and Message Batches.

*How do we see what our applications send to Claude?*
Use Bedrock's invocation logging service, which captures the prompts and completions tied to your usage.

*Does switching logging on expose that content?*
No. AWS and Anthropic gain no access to your content when you enable the service.

*How much history should we keep?*
Anthropic advises at least a 30-day rolling log, so that you can understand your activity and look into any potential misuse.

*Our Java services have no AWS credentials. How do they authenticate?*
They can use a bearer token. With Anthropic's Java SDK, put the token in the `AWS_BEARER_TOKEN_BEDROCK` environment variable and build the backend from the environment:

```java
import com.anthropic.bedrock.backends.BedrockBackend;
import com.anthropic.client.AnthropicClient;
import com.anthropic.client.okhttp.AnthropicOkHttpClient;

AnthropicClient client = AnthropicOkHttpClient.builder()
    .backend(BedrockBackend.fromEnv())
    .build();
```

To supply the token in code, replace `BedrockBackend.fromEnv()` with `BedrockBackend.builder().apiKey("your-bearer-token").region(Region.US_WEST_2).build()`, importing `Region` from `software.amazon.awssdk.regions`.

*Can we send user profile IDs?*
User profiles work on `bedrock-runtime` with models that accept a user profile ID. Place the ID in the body of the request, because this endpoint doesn't take it as a header.